**Two host lists behind each vendor API call**

Vendor API calls in the road trip planner, a Claude Managed Agents quickstart in anthropics/claude-quickstarts, break if the vendor's host is missing from either of two lists, and each omission produces a different failure. Wildcards are not used; the host is spelled out exactly. One list belongs to the environment and the other to the individual vault credential, and both fields are named `allowed_hosts`.